**Scale is the unlimited tier of the Claude API, isn't it? That's what I put in our budget deck.**

The deck needs a fix. Scale has a monthly spend cap of $200,000 USD. That's the largest of the three tier caps, above Start at $500 USD and Build at $1,000 USD, but it's still a maximum on what the organization can spend on the Claude API each calendar month.

The tier without a monthly spend cap is Custom, where the organization arranges its limits with its account team. One caution: on Claude Platform on AWS and Claude Models on Google Cloud (Anthropic managed), the Claude Console displays **Custom tier** for every organization, and the Start, Build and Scale caps still apply there.